Months ago, a freelancer created a secret at platform.claude.com for a personal project. Now a client who runs a wedding-speech helper wants Claude billed through AWS, so the freelancer points the code at the new endpoint, reuses the old secret, and gets nowhere.

That key cannot work. Keys created in the standard Claude Console at platform.claude.com are for first-party API access, and they don't work with the Claude Platform on AWS endpoint. API keys for Claude Platform on AWS are managed in the AWS Console, not the Claude Console.

To get the right one, the freelancer opens the AWS Console in the client's account, goes to **Claude Platform on AWS → API keys**, clicks **Generate a key**, and copies the key value. The value goes into the `ANTHROPIC_AWS_API_KEY` environment variable. The principal using it also needs the `aws-external-anthropic:CallWithBearerToken` IAM action in addition to the usual API permissions.